**Getting an edited agent into new trips**

New trips start using an edited agent once setup has been run again, because the re-run turns the edit into a fresh agent version. When the edited agent is the reviewer, the planner's roster, the `multiagent` list that names the reviewer, is re-pinned in the same run. This versioning applies to the planner and reviewer agents that `./agents/setup.sh` manages through `ant apply` in the road trip planner, a Claude Managed Agents quickstart from Anthropic.